**Where did Claude fit into etoro's rebrand, and how fast was it?**

etoro launched its "Know better" rebrand in ten weeks versus 6+ months, according to Anthropic's case study. The rebrand had to cover more than 22 websites plus the localized work beneath them, and it had to be compliant in every territory. etoro's teams worked with Curious Endeavor, a brand-implementation partner. Claude came in at two stages. Research and strategy ran on custom methods built with Claude, and the full implementation then went through Claude Design, which etoro used to build pages and components in Figma.